`displayName` is one of the display fields that a Claude Code marketplace entry can set for a plugin, and it can also appear in `plugin.json`, the plugin's own manifest. When both define a display field, the value in the marketplace entry overrides the one in the manifest. The entry's `strict` field, which concerns adding components to a plugin that has a manifest, has no bearing on this. An entry with a different `displayName` therefore overrides "Deploy Tools" in this manifest:

```json
{
  "name": "deploy-tools",
  "displayName": "Deploy Tools"
}
```